**Terraform is printing `-target` warnings while I remove Anthropic's access to our S3 bucket. Safe to type `yes`?**

Those warnings are expected. What decides whether to continue is the plan: every resource it lists must be an `aws_iam_role` or an `aws_iam_role_policy`. Removing only the roles and their policies is what keeps your data. If the list checks out, type `yes`.

For a customer-owned bucket used with Enterprise Frontier Safeguards (EFS, in beta), the command to run is the removal command in the header of the bucket's Terraform file. Run it in the folder that holds that file, with the region and the values you used at setup. A later apply creates the roles again. This step belongs at the end, after the delete of the bucket's External Storage (Anthropic's record of the bucket) has finished.